**Do I have to pay for a complete run before I can audit an old Claude API eval? It hasn't been touched in months.**

A complete run isn't needed. The first step is only to confirm that the eval actually runs, and you have two ways to do that: execute it once end-to-end on a handful of cases, or find a recent results file. Don't skip this step, because a surprising number of discussions about eval quality turn out to be about code that does not currently run. Once that is confirmed, make each check against the eval's real code, config and data. The README's description is not what you audit.